**New here. What's the least my endpoint can do if I only want copies of conversations as they happen?**

It can approve everything and keep what it receives. Inference hooks, available only to Claude Enterprise organizations, send a signed HTTPS `POST` with the conversation transcript to an AI security server that you host, and wait for its verdict. Nothing requires that server to judge content. For real-time capture without policing, return the same body for every request, whatever the transcript says:

```json
{"action": "allow"}
```

Once that response is sent, save the frame (the request body Anthropic delivered). You end up with a live stream of transcripts and no denials from your server. A bare server like this also accepts unsigned requests, so add signature verification before enforcement is turned on.